**Campfire and Anthropic's "cookbook"**

Campfire's engineering team, led by CTO Paul Nichols, used Claude's financial "recipes" API framework for rapid deployment in the company's accounting software. Anthropic's case study says the framework enabled Campfire to optimize its roadmap to save the largest number of customers the most time. John Glasgow, CEO and Founder of Campfire, said: "Our engineering team found a lot of value in Anthropic's 'cookbook' to build AI into our product."